Files API billing on Claude Platform separates managing a file from using it. File operations such as upload, list and delete are free. Charges arise when a file's content is used in a Messages API request, where that content is billed as input tokens. Referencing an uploaded file by its `file_id` saves a repeat upload, but the content still counts toward the input tokens of the message.